**The organization-wide tool policy in Claude Enterprise**

The organization-wide tool policy sets the outer limit for connector access in a Claude Enterprise organization. It can be reviewed under Organization settings > Connectors. Connector grants in custom roles narrow access within this policy and can't widen access past it. An admin preparing role-based permissions should review the policy while adding the connectors that the roles will govern.